A data-journalism team runs a homemade agent that cleans public datasets. They maintain its containers themselves, keep its settings in unversioned files, and lose its state whenever a machine restarts.

Claude Managed Agents, Anthropic's managed agent infrastructure, is reached through three APIs in the Claude API, all in beta:

- The Agents API defines reusable, versioned agent configurations (`POST /v1/agents`, `GET /v1/agents`), replacing the loose settings files.
- The Environments API configures sandbox templates for agent sessions (`POST /v1/environments`, `GET /v1/environments`), taking over from the container setup.
- The Sessions API runs stateful agent sessions in managed cloud sandboxes (`POST /v1/sessions`), with events streamed from `GET /v1/sessions/{id}/events/stream`.

The team would describe its cleaning agent as a configuration, describe its sandbox as a template, and run each dataset job as a session.